Lena handles billing operations, and a new client signed this morning. The client has to be entered in the company's tax system, Anrok, together with a certificate it sent over and its first sale, which is for a product the company has just launched. She assumed Claude could only look things up, and asks a colleague whether it can do the entry as well.

With the Anrok plugin from the Claude marketplace, it can. The plugin takes actions in addition to reading data. Its listing puts it this way: "Then take action: create a transaction, add a customer, upload a certificate, or map a new product to the right tax category."

Lena's morning touches all four. The client is the customer to add, the document is the certificate to upload, the launch is the product to map, and the sale is the transaction to create.